Isometric calls itself "the agentic certification platform for the industrial economy." Its Claude marketplace listing explains how the work is divided: Isometric's AI agents operate alongside human verifiers and review every data point. The stated aim of this arrangement is that expert judgment is freed for "the calls that matter."